**Glossary with usage notes: Claude Managed Agents terms from June 9 and 10, 2026**

**Scheduled deployment.** A way to run Claude Managed Agents sessions on a cron schedule, supported from June 9, 2026. It removed the need to manage a scheduler yourself. *Reach for it when* an agent should start by the clock, such as a link checker that runs each morning.

**Environment variable credential.** A kind of credential that Managed Agents vaults began supporting on June 9, 2026. It securely injected a secret into the agent's sandbox. *Reach for it when* the agent calls a CLI, an SDK, or another service that authenticates through environment variables.

**`session_thread_id`.** A field added to the `session.thread_*` webhook events on June 9, 2026. Its value identifies the multiagent thread that triggered the event. *Reach for it when* one handler receives events from several threads and has to attribute each event, for example by grouping log lines under that value.

**Work listing endpoint.** The call that lists pending work for a self-hosted sandbox:

```
GET /v1/environments/{id}/work
```

It became available on Claude Platform on AWS on June 10, 2026. *Reach for it when* you operate a self-hosted sandbox and want to see what is waiting for it.

**`GetEnvironment`.** The IAM action that authorized the work listing endpoint on Claude Platform on AWS. *Reach for it when* writing the IAM policy for whatever identity makes that call.

The first two terms concern starting a session and supplying its secrets. The last three concern observing activity, through webhook events or through a direct request for pending work.